The Pixeltable plugin in the Claude marketplace covers integrations with 25+ AI providers. Its listing names eight of them: OpenAI, Anthropic, Gemini, Groq, Bedrock, Together, Fireworks, and Ollama. The plugin, which helps users build multimodal AI applications on Pixeltable's declarative table framework, gives guidance on these provider integrations alongside tables, computed columns, and embedding indexes.